**From a recording to a set of interview questions**

Someone who has an audio file and wants suggested interview questions about its content can chain two services: Deepgram converts the audio to text, and Claude writes questions from that text. In Python, the handoff is a JSON file holding Deepgram's output; the transcript is loaded from it, sent to `claude-opus-5-5` with the Anthropic Python SDK, and the questions are printed. A worked version of this pipeline is the Claude Cookbook notebook "Transcribe an audio file with Deepgram & use Anthropic to prepare interview questions!", dated April 10, 2024.